**Output style menus in Claude Code: `/config` and the VS Code extension**

Claude Code has two menus for picking an output style, the instructions that shape Claude's role, tone, and response format. In the terminal, run `/config` and select **Output style**. In the VS Code extension, type `/` to open the command menu and select **Output styles**. The VS Code menu includes your custom styles and requires Claude Code v2.1.257 or later. Both menus save the selection to `.claude/settings.local.json`.